Does a longer, more thorough-looking report make a Claude agent more accurate? Not in Anthropic's test of a small agent that triages bug reports, run on an earlier model. A six-section memo, a two-line answer (the original), and a one-line answer all landed between 78% and 85% correct, differing only within run-to-run noise. Their costs per run were $1.40 USD, $0.57 USD, and $0.49 USD respectively. The only thing changed was the final-answer instruction, which should ask for the answer that will actually be read.